**Worked example: checking a sensitivity table under the lbo-model skill**

Suppose an LBO (Leveraged Buyout) model built with the lbo-model skill, part of the model-builder plugin in Anthropic's financial-services repository on GitHub, has a base entry multiple of 10.0x and needs a table showing how returns change. Returns are measured as IRR (internal rate of return) or MOIC, which is total proceeds divided by total investment.

The returns section comes earlier, and the table depends on it. The skill's checklist confirms that exit or terminal values are right, that the investment is negative and proceeds are positive, and that the IRR/MOIC formulas reference complete ranges. Wrong signs and incomplete ranges are the causes it names for IRR errors.

Next comes the grid. It must be 5×5 or 7×7, because an odd dimension gives a true center cell. The axis follows `[base-2Δ, base-Δ, base, base+Δ, base+2Δ]`, which with a step of 1.0x yields `[8.0x, 9.0x, 10.0x, 11.0x, 12.0x]`. The other axis is built the same way around its own base assumption.

The center cell then represents the base case, so its output has to equal the model's actual IRR or MOIC. That match confirms the wiring. The cell gets a medium-blue `#BDD7EE` fill and bold font.

Every data cell holds a formula and shows its own distinct value, and the values move sensibly: a higher exit multiple should give a higher IRR. Identical numbers across the grid mean the formula is ignoring the axes and needs mixed references like `$A5` and `B$4`.

Formatting follows the model-wide rules: blue (0000FF) for hardcoded inputs, black (000000) for calculated formulas, purple (800080) for same-tab links and green (008000) for cross-tab links. Numbers are right-aligned, and no #REF!, #DIV/0!, #VALUE! or #NAME? may appear.